An artifact is how Claude Cowork can publish a design drift report so that the design-system team has one link to it. The artifact can keep a running count of high-severity items that remain open. Re-running the drift review skill, or scheduling it, refreshes the report. An example request:

```text
Publish that drift report as an artifact for the design-system channel. Keep a running tally of high-severity items still open.
```